Suppose a team wants every report Claude produces in a Slack channel to be formatted as a table, across all threads. One message asking Claude to remember the rule takes care of it:

```text
@Claude remember for this channel: reports go out as tables
```

A request phrased this way is how conventions get into Claude Tag's channel memory, the per-channel instructions that Claude reads whenever a session runs in that channel.